`code-reviewer`, the general code review agent in Anthropic's PR Review Toolkit plugin, attaches a numeric score to the issues it finds. The scale runs from 0 to 100, and the plugin's README marks the range 91-100 as critical. This differs from the plugin's `pr-test-analyzer` and `type-design-analyzer` agents, both of which rate on a 1-10 scale.